When a Claude Desktop on 3P configuration uses a deprecated field, the app displays a warning about it. An administrator who wants that notice out of sight can set `disableConfigDeprecationWarnings`, a boolean managed-configuration key introduced in version 1.40609.0 and labeled "Hide configuration deprecation warnings". One message survives the setting, which is the last reminder shown in the final 24 hours before the cut-off.